**Q: Trigger phrases for the client-report skill in anthropics/financial-services?**

There are five: "client report", "performance report", "quarterly report for [client]", "generate reports" and "client statement". They appear in the description at the top of the skill's SKILL.md file, which belongs to the meeting-prep-agent plugin in Anthropic's repository:

```
---
name: client-report
description: Generate professional client-facing performance reports with portfolio returns, allocation breakdowns, and market commentary. Suitable for quarterly or annual distribution. Triggers on "client report", "performance report", "quarterly report for [client]", "generate reports", or "client statement".
---
```

In the third phrase, `[client]` is a placeholder for the client the report is about. All five phrases lead to the same skill, which builds client-facing reports covering returns, allocation and market commentary.